**A silent hang that ends after 10 to 30 seconds**

Timeouts after 10 to 30 seconds, with no error message from the Zoom Windows SDK, suggest that an app is not processing Windows messages. Two more signs belong to the same picture: the debug output says "waiting..." while nothing follows, and callbacks never run at all. The Zoom plugin's Windows message loop guide groups these four symptoms under the heading "How to Tell if Message Loop is Missing".